**Q: I'm new to Zoom's partner APIs. If I want to pull the paid subscriptions for a Zoom partner, what do I call?**

Send a GET request to `/commerce/subscriptions` in the Zoom Commerce API. Its operation ID is `getAllSubscriptions`, and it returns the paid subscriptions for a Zoom partner. With the base URL `https://api.zoom.us/v2`, the full request is:

```
GET https://api.zoom.us/v2/commerce/subscriptions
```

This endpoint is listed under the Subscription tag in `commerce.md`, the Commerce reference file of the partner-built Zoom plugin in Anthropic's knowledge-work-plugins repository. That file notes that scopes are defined per operation and often use granular names, so look up the exact scopes on the Zoom API Hub operation page before you build against it.